Opening a matter in the regulatory-legal plugin of Anthropic's claude-for-legal repository means answering who is represented (a client, or an internal business unit if in-house) and who is on the other side, possibly more than one party. The user also gives a matter type, a confidentiality level, and 2–5 sentences of key facts on the subject, stakeholders and stakes. Overrides to the practice playbook for this matter are recorded too, such as "client requires 24-month LoL cap not 12", along with the slugs that name connected matters. These questions form the intake interview of `/regulatory-legal:matter-workspace new`.